`.claude/commands/dedupe.md` is a command file in the anthropics/claude-code GitHub repository, the repository for Anthropic's Claude Code agentic coding tool. Its frontmatter describes it in four words:

```
description: Find duplicate GitHub issues
```

The body opens with the instruction "Find up to 3 likely duplicate issues for a given GitHub issue." A numbered list of five steps follows, which Claude is told to follow precisely.